**"Requirements rise" in the Anthropic Terraform provider's REVIEW.md**

"Requirements rise" is the last of the five classes of breaking change in REVIEW.md of the Anthropic Terraform provider. It counts changes to the minimum Terraform version or the plugin protocol, for which the file points to `terraform-registry-manifest.json`. It also counts changes to the registry address and to the platforms in the release build, along with a dependency bump that changes behaviour on the wire.